**Briefing: What the EULER Listing Claims and Which Tools It Names**

**Subject.** EULER, a partner program plugin in the Claude marketplace.

**Claim about actions and answers.** EULER's marketplace listing states that the plugin provides "instant actions and answers on deals, commissions, onboarding, and partner performance, no dashboard required." This is the listing's own description of the product.

**Claim about partners.** The same listing says that partners can register deals through the plugin. It also says that they can access live data across their pipeline, enablement, certifications and payouts, and it ends that series with "and more," so the four named areas are not presented as a complete list.

**Contact and portal tools.** Three of EULER's tools have names that refer to partner contacts or to a portal. They are `list_partner_contacts`, `create_partner_contact` and `invite_partners_to_portal`. The first name uses the plural `contacts`, and the second uses the singular `contact`.

**Flow and quiz tools.** Four further tools come in two matching pairs. The tool `flows` appears alongside `flows_manage`, and `quizzes` appears alongside `quizzes_manage`. In each pair, one name is a plural noun and the other adds the suffix `_manage`.

**Count.** The three contact and portal tools and the four flow and quiz tools make up seven of the 24 tools that the EULER plugin lists for use with Claude.